# How Claude Tag reuses identity tokens at a gateway

Claude Tag's federated agent access lets an organization connect a gateway, an AWS role, a Google Cloud identity, or an authorization server. When Claude calls a connected gateway, its requests carry a signed token, and the token's ID is the `jti` claim. Administrators who read gateway logs often notice the same `jti` on requests made within a few minutes of each other. That pattern is normal.

Claude keeps using one token for a session's requests to the same gateway for about five minutes. Reuse ends earlier if the gateway answers 401 to that token. A plain 403 has no such effect: after a 403, the token isn't refreshed.

Reuse does not mean that a session shows exactly one ID per five-minute window. A busy session can have many tokens in use at the same time, so the log mixes repeated IDs with new ones during those minutes.

This behavior rules out per-request replay detection at a gateway. A gateway that treats a second appearance of a `jti` as a replay ends up rejecting almost everything Claude sends. The checks to rely on are the other four: signature, audience, expiry, and subject.

Token exchanges follow a different pattern, summarized here:

| Receiver | How often it sees a given token |
| :- | :- |
| Your gateway | On many requests, for about five minutes or until it answers 401 |
| Google Cloud | Once per exchange |
| An authorization server | Once per exchange |